A podcast distributor's agent uploads cover art through web forms. In development, browser and agent ran on one laptop, and the built-in path check confined uploads to an artwork folder. Production moved the browser to another container, nothing complained, and the developer took that silence as approval.

The check shipped with the browser toolset (beta, Claude Python and TypeScript SDKs) is `BetaLocalFilePolicy` in Python and `BetaNodeFilePolicy` in TypeScript. It inspects paths on the filesystem of the process running the SDK. A remote browser reads and writes its own filesystem, so the check gives it no protection.

The silence means nothing either, because the SDK can't detect that a browser is remote. The developer keeps `file_upload` off until the driver checks upload paths where the browser runs, with a `BetaFilePolicy` of its own.